For weeks, a furniture retailer was approved for Anthropic's safeguards through its product-description generator. This morning the vendor's status check shows the retailer as turned down, and an account manager suggests toggling the qualification flag off and on.

Toggling won't help. On Claude Platform, a user profile whose `programs.efs.status` (`Programs.Efs.Status` in C# and Go) is `rejected` has had Enterprise Frontier Safeguards (EFS) declined or withdrawn. The one value covers both a customer who was never approved and one whose approval was taken back. Marking the profile as eligible again doesn't change it.

The vendor's correct move is to treat the retailer as a customer without EFS from this point, and to make its routing code handle `rejected` for established customers as well as new ones.